**`model` and `speed`: the entry fields that always reach a streamed retry**

`model` and `speed` are two fields of a fallback entry, an item in the list that you give the Claude SDKs' client-side refusal fallback middleware (beta). They are the only entry fields that the TypeScript, C#, Java, and Ruby SDKs apply when they retry a streaming request. Other entry fields, such as `thinking` or `output_config`, don't take effect on streamed retries in those four SDKs. The Python, Go, and PHP SDKs apply every field of the entry.